**Q: I'm on a Claude subscription with a recent Claude Code version, but I can't use `/eval-builder`. I did set `DISABLE_TELEMETRY` a while back. Could that really be related?**

It could be the cause. Claude Code's `/eval-builder` command, which is in public beta, requires telemetry to be left on. Setting `DISABLE_TELEMETRY` turns the command off, and so does `CLAUDE_CODE_DISABLE_NONESSENTIAL_TRAFFIC`. A few other settings have the same effect, so those two aren't the only ones that can disable it.

If telemetry is on and the problem remains, go through the other requirements: Claude Code v2.1.346 or later, a Claude subscription, and no `ANTHROPIC_API_KEY` environment variable set in your shell or settings.